**Q: Which normalization adjustments does the datapack-builder skill expect, and are they all simple add-backs?**

They aren't all add-backs. The datapack-builder skill, from the investment-banking plugin in Anthropic's financial-services repository, lists six common adjustments for Claude to document, each with its own treatment. Restructuring charges are added back only if they are truly non-recurring. Stock-based compensation is added back per industry standard. Acquisition-related costs are added back, with the amounts specified. Legal settlements or litigation costs are evaluated for recurrence risk, meaning the chance that they happen again. Asset sales or impairments are excluded from operating results. Related party adjustments are normalized to market rates.